**Adding a fourth header to three saved ones**

With three headers already saved for an AI security server, adding one more means typing four values, not one. Claude Enterprise Inference hooks keep header values encrypted and show just the names once saved, so any modification needs the whole set entered again. The set can grow to 16 static entries, each value in printable ASCII, and it travels with every verdict request so the server can authenticate who is calling. The control is labeled **Custom request headers**.